### A manager sign-off before payouts: who enforces it?

Asked by a backend developer: "Our payout agent runs on the Claude Messages API with async tools. A `get_signoff` tool eventually returns 'approved' or 'denied'. Is it enough that Claude reads that answer and only then pays?"

No. With async tools, your application answers a slow call with a `tool_result` whose `status` is `"running"` and sends the real result later. For a risky step such as a deploy, refund or payment, any required approval or check has to be enforced in your application's own code, which is the main safeguard. Claude's reading of a tool result should never be the thing that holds the step back. Put the sign-off test inside the function that performs the payout.